**Two browser profiles, so two browser toolset entries? And can I name my own helper tool `browser`?**

No to both. A Claude API request can contain only one browser toolset entry (`browser_toolset_20260801`), and no other entry in `tools` can be named `browser`.

Sharing a name with one of the toolset's members is a different matter and is allowed. A custom tool, or a member of the computer toolset, can be called `screenshot` even though the browser use tool has a `screenshot` member. Claude's calls stay distinguishable because of the `toolset_name` field: a `tool_use` block for a browser member carries `"toolset_name": "browser"` next to the member's `name`. Check that field together with `name` when routing a call, since `name` alone can be ambiguous.